# Glob patterns in Claude Code deny rules

Deny rules in Claude Code's permissions gained glob pattern support in the tool-name position in version 2.1.166 (June 6, 2026). This pattern denies all tools:

```
"*"
```

Allow rules were stricter: they rejected globs that were not MCP (Model Context Protocol) globs. The release also added a startup warning for unknown tool names that appeared in deny rules.